# How to prepare a spreadsheet for the TRES contact import

These steps cover what needs attention, and what doesn't, before giving a CSV or XLSX file to tres-import-contacts, the address book import skill in the TRES Finance plugin for Claude Code.

1. **List every tag a contact should end up with.** The tag mutation, `setCustomAccountNameLabelTags(identifier: String!, tags: [String]!)`, replaces existing tags entirely, and the skill does no automatic merging. If a contact already has `["Exchange", "Custodian"]` and you want to add Vendor, write all three in the Contact Tag cell. A cell with only Vendor overwrites the other two. The skill tells Claude to flag this when updating existing contacts that have tags.
2. **Separate tags with commas and ignore stray spaces.** The skill trims `" Exchange , Custodian "` to `["Exchange", "Custodian"]`.
3. **Enter addresses and names as you want them sent.** Address case is not normalized, because `setCustomAccountName` accepts addresses as-is. Special characters in names pass through unchanged, since TRES handles unicode in labels.
4. **Save from Excel as usual.** According to the skill, Excel-saved CSVs begin with a UTF-8 byte-order mark (`\ufeff`) that corrupts the first header, which is why every CSV is opened with `encoding='utf-8-sig'`. Files from European Excel exports, which use `;` in place of `,`, are covered by a semicolon retry when comma parsing misses the expected headers.
5. **Leave trailing blank rows alone.** The openpyxl library reads empty rows at the bottom of an XLSX sheet, and the skill drops rows in which all values are `None` or empty.